"Set up the second install" is the fourth and last step of adding a replacement install in a certificate option change on a Claude Enterprise MCP tunnel. Follow the Helm setup or the Docker Compose setup from start to end, treating the install as another install of an existing tunnel. Use the new certificate option, along with any `gateway.replicaCount` that you chose on Helm to stay within three tunnel clients (pods and hosts).